The founder of an inventory platform keeps hearing that customers run agents continuously in the cloud and want them to reach his system. He is tired of maintaining a one-off hookup for each agent and asks what to build.

Anthropic's recommendation depends on that exact goal. If production agents in the cloud should reach a system, build a Model Context Protocol (MCP) server and make it excellent. An MCP server exposes a system's capabilities to compatible clients through a common protocol. Anthropic's design patterns include making the server remote, grouping tools around intent and leaning on standardized auth. Anthropic also says every integration built on MCP strengthens the ecosystem, with fewer edge cases to solve alone and fewer bespoke integrations to maintain, which addresses the founder's maintenance complaint.